Documents kept in Downloads, Documents or Dropbox may be out of reach if Anthropic's `employment-legal` plugin was installed project-scoped, since it could then read only the current directory. The remedies are to move the files into that folder or to reinstall user-scoped following QUICKSTART.md. The `cold-start-interview` skill in the claude-for-legal repository has Claude raise this a single time, when the working directory is inside a project, and wait for the user's choice. No warning is given when the session runs from the home directory.